**Questions and answers: the eval behind `/claude-api hillclimb`**

*Can I start iterating on my Claude API app's prompts and add measurement later?*

Not in this flow. Hill-climbing is a loop of running a fixed eval, studying failures, making a change and running again, and a runnable eval script is a hard prerequisite. With nothing to measure against, each change is just editing and hoping.

*What qualifies as a runnable eval script?*

It is a command you can launch from the command line. It exercises the app on a fixed set of prompts, prints a score, and writes out results for each case. Expect to supply both the command and the location of those per-case results.

*I have no such script. What now?*

Stop and run the `/claude-api build-eval` flow. Return to hill-climbing when you have two things in hand: the script and a baseline number, meaning the score of the app before any changes.

*My team wrote its own eval and it runs fine. Is that enough?*

Running is not the same as being trustworthy. An eval that did not come out of `/claude-api build-eval` has not been through the audit checks, so its cases, its runner and its grader should all be audited first.

*Do the checks required before round 1 replace that audit?*

No. They are the must-pass subset of the full audit, not the whole list.

*Why delay round 1 for this?*

The harness may be giving misleading results, and that needs ruling out before a round is spent. Climbing a broken measurement is worse than not climbing: you "improve" an artifact of the harness, declare a win, and ship nothing.